**Q: My skill keeps failing one test case. I assume skill-creator's approach is to add strict rules until my examples pass?**

No. The "generalize from the feedback" principle in Anthropic's skill-creator skill (claude-plugins-official repository) points the other way. It holds that a skill is meant to be used across very many different prompts. Iterating on a few examples is only a way to move faster, since you know them well and can assess new outputs quickly. A skill that works only for those examples is, in its word, "useless."

For a stubborn issue, it suggests trying different metaphors or recommending different patterns of working, instead of "fiddly overfitty changes, or oppressively constrictive MUSTs." It notes that such experiments are relatively cheap to try and may land on something great.